**An extra content block as an observation**

An extra content block lets your application volunteer a fresh screenshot or accessibility tree to Claude's browser use tool (`browser_toolset_20260801`) and so save a round trip. It goes on the last result of a batch (a turn with several calls) that isn't a tab-management call, because tab-management results must be exactly one `browser_state` block. Capturing an image after each call is unnecessary. A supported model such as `claude-opus-4-8` typically closes a batch with `screenshot`, `read_page` or `get_page_text`.